**Syncing joiners and leavers with an access group**

Hannah's nightly job puts new hires into the right access grouping without trouble, but its step for taking people out misbehaves. She copied the line for adding and left the group's ID in front.

The Anthropic TypeScript SDK manages members of an RBAC (role-based access control) group under `client.organization.rbacGroups.members`, and the first argument varies. `list(rbacGroupID, { ...params })` sends GET /v1/organizations/rbac_groups/{rbac_group_id}/members and returns `RBACGroupMembersPageCursor`. `add(rbacGroupID, { ...params })` sends POST to that path and returns `RBACGroupMember`. `remove(userID, { ...params })` starts with the user ID rather than the group ID, sends DELETE /v1/organizations/rbac_groups/{rbac_group_id}/members/{user_id} and returns `DeletedRBACGroupMember`.

```ts
// client is the Anthropic SDK client
const members = client.organization.rbacGroups.members;
const page = await members.list(rbacGroupID, { ...listParams });
const added = await members.add(rbacGroupID, { ...addParams });
const removed = await members.remove(userID, { ...removeParams });
```